A sticky note on Mei's monitor reads "ask Claude to check its work." She maintains data-cleaning code for a university research lab, and she would like to throw the note away.

In Claude Code, a verification skill replaces the note. A skill is a folder with a `SKILL.md` file containing a name, a description and a procedure. The description acts as the trigger. When Mei asks Claude to refactor a parsing function and the work finishes, the change matches the description, so the skill fires on its own. She does not have to type a request for it. Once triggered, the skill walks through the same steps every time, so Monday's refactor and Thursday's refactor get identical checks. Her job is to write a description that matches the kind of finished change she wants checked.